Reasoning that the most powerful login must cover everything, the builder of a home-brewing advice app prepares to create an agent and a memory store with his organization admin sign-in.

Claude Managed Agents resources in the Anthropic Terraform provider (`anthropics/anthropic`, in beta), such as `anthropic_beta_agent` and `anthropic_beta_memory_store`, need a credential that acts in one workspace. On the Claude API, four kinds qualify:

- a plain `ant auth login`, the usual choice at a terminal;
- a Workload Identity Federation profile with the `workspace:developer` scope, the usual choice in a pipeline;
- a workspace-scoped API key;
- an unscoped API key (not an Admin API key) with `workspace_id` set in the provider block, from provider 0.2.0.

API keys are for cases where neither a login nor a federation profile works. Since his `org:admin` login became the active profile, he switches back with `ant profile activate <profile>` before applying.